# Practice problems: attaching an EFS bucket with the Python SDK

These exercises concern customer-owned storage in Enterprise Frontier Safeguards (EFS, beta), with an activated Google Cloud Storage bucket and this Admin API call, which sends `POST /v1/organizations/workspaces/{workspace_id}`:

```python
import anthropic

client = anthropic.Anthropic()

workspace = client.beta.organization.workspaces.update(
    "wrkspc_01AbCdEfGhJkLmNpQrStUvWx",
    inference_data_privacy={
        "safeguards_storage": {
            "type": "external",
            "external_storage_id": "estrg_01SDCCSbTxrXDpWc1phhtcfK",
        },
        "human_review": {"type": "disabled"},
    },
    betas=["efs-2026-10-01"],
)

privacy = workspace.inference_data_privacy
if privacy and privacy.safeguards_storage:
    print(f"safeguards_storage: {privacy.safeguards_storage.type}")
```

**1. The call succeeds and the bucket's status is `active`. Can production traffic start?**
Not yet. An attach takes effect after a delay, so first confirm that objects arrive in the bucket.

**2. The target workspace is on Legacy Zero Data Retention (ZDR). What does success change?**
The workspace moves to EFS.

**3. The call fails, and its `message` says the workspace can't move to your own storage. What next?**
Create a workspace with the bucket already attached, by passing the same `inference_data_privacy` settings in a Create Workspace request. It will use EFS even though the organization has Legacy ZDR.

**4. That create request returns `workspace_created_incomplete`. Should the script retry?**
No. The workspace exists, so the request shouldn't be repeated.

**5. A colleague ports the create step to Go, and another to PHP. What is the settings object called?**
It is `InferenceDataPrivacy` in Go, as in C#, and `inferenceDataPrivacy` in PHP, as in Java.

**6. Someone proposes attaching the bucket's encryption key to the workspace as its customer-managed key. Is that sound?**
No. The workspace should get a different key from the bucket's own, and the choice deserves care because attaching a customer-managed key to a workspace is permanent.